**I was told the only safe place to split a Claude conversation for compaction, if I want thinking to stay valid, is right before a user message. Is there really no alternative?**

There is a second option. In keep-tail compaction, the beta Messages API feature that summarizes older turns and keeps recent ones word for word, you can also cut at the end of a request you already made. Compact exactly that request's `messages`, then keep everything your history has gained since and send it after the returned summary block. For developers who send thinking blocks back on a model with preserved thinking, this cut meets the kept-thinking condition on cut placement, just as a cut between a reply and the next `user` message does. Both requests carry `compact-2026-09-04`.